Block order in the `content` of a Claude API response puts thinking blocks, which hold Claude's reasoning, ahead of `text` and `tool_use` blocks. Server tools create the one exception: after a tool result, further thinking blocks can appear within that same response. The count isn't fixed, since a response may contain none, a single one, or several consecutively. Each individual block has one kind of content, either reasoning or one progress update.